An agent marking up a shared screen in the Zoom Cobrowse SDK has four annotation tools, as listed by the Zoom plugin's features reference in Anthropic's knowledge-work-plugins repository. To point to elements, the tool is Arrow. A transparent highlight comes from the tool named Highlight. Freehand drawing uses Draw, and highlighting the cursor position is the job of Pointer.